Custom Data Retention Controls are a Claude Enterprise feature that lets administrators configure the organization's retention window, meaning the period for which data is kept. The available range starts at 30 days and extends to indefinite retention. Conversations are retained according to the policy the organization sets, and Anthropic recommends that administrators review their data retention policies as Claude usage grows.